**Got self-hosted Claude Managed Agents running on Kubernetes and now I want to tune it. Where can I see what the Helm charts let me set?**

Look inside the release archive that you installed from. Each of the two charts explains its values in comments within its own values file.

- `kubernetes/server/chart/values.yaml` covers the server chart, `cma-server`, which applies the database schema and runs the servers.
- `kubernetes/chart/values.yaml` covers the sandbox chart, `cma-sandboxes`, which runs the dispatcher and the sandbox pods where agents' shell and file tools execute.

Both paths are relative to the top directory of the extracted archive. The shorter path, without `server`, is the sandbox one.